**Where the new signer comes from when you supplied the server certificate**

Your own certificate system produces the replacement certificate authority (CA) if the Claude Enterprise MCP tunnel was deployed with a server certificate you provided. What it produces should sit at the top of its chain and sign itself, which is to say a self-signed root CA, and it has to satisfy every one of the tunnel's CA certificate requirements. This happens in the "Create the new CA" step.